Marisol manages a dental practice and has been saving toward her first investment property. She already talks through her budget with Claude, and she wishes the same conversation could help her judge whether a specific property is a sound purchase and show her what experienced investors have written about similar situations.

The BiggerPockets plugin, listed in the Claude marketplace, is built for this. It brings real estate investment analysis into Claude and does two jobs: it underwrites real estate deals, meaning it works through a deal's financial numbers, and it searches BiggerPockets' investing library. To use it, Marisol opens the BiggerPockets listing at claude.com/marketplace/plugins/biggerpockets, chooses "Add to Claude", and signs in with her BiggerPockets account. Searching the library is open to all members, while the deal calculators require BiggerPockets Pro or an active free Pro trial.